**Q: For a demo I want our agent to run once with only its non-MCP tools. What would the Python call look like in Claude Managed Agents?**

Send two overrides in the same `agent_with_overrides` object. One is a `tools` list without the `mcp_toolset` entries that point at the agent's MCP servers, and the other is a cleared `mcp_servers`. Here `tools_without_mcp` is the complete list of tools that the demo session should have:

```python
session = client.beta.sessions.create(
    agent={
        "type": "agent_with_overrides",
        "id": agent.id,
        "tools": tools_without_mcp,
        "mcp_servers": [],
    },
    environment_id=environment_id,
)
```

Clearing `mcp_servers` alone returns 400 if such toolsets remain in the effective `tools`, which includes tools inherited from the agent. The change lasts for this session only, and the agent keeps its servers.